Priya's deployment service drives Claude Code through the SDK, and its sessions often start a long build in the background. After an upgrade she noticed that when her service process went away, the build ended with it.

This was a deliberate change in Claude Code 2.1.333 (November 30, 2026). SDK sessions began ending background commands, monitors and wakeups once two conditions both hold: the host is gone, and no subagent is running. If Priya wants to opt out of that cleanup, she sets this variable:

```
CLAUDE_CODE_PRINT_BG_WAIT_CEILING_MS=0
```

The same release added `keep_alive` lines to stream-json output. Priya's service reads that stream line by line, so her parser should expect those lines among the others.